After running other review tools, a mobile developer usually copies each complaint into a notes file and then hunts through the project for the line it refers to. He wants to go from report to fix with fewer steps.

Ultrareview in Claude Code shortens that path. It is a research preview that sends a fleet of reviewer agents through a branch or pull request in a cloud sandbox, and each reported finding is independently reproduced and verified.

```text
/code-review ultra
```

When the review finishes, Claude Code shows the verified findings as a notification in his session. Every finding carries the file location and an explanation of the issue, so he can ask Claude to fix it directly in the same session. Running it requires signing in with a claude.ai account.